**`forceRemoteSettingsRefresh` on self-hosted runners**

`forceRemoteSettingsRefresh`, set to `true` in the `managed-settings.json` of a runner image, stops a Claude Code self-hosted environment session from starting when its fetch of server-managed settings fails.

```json
{
  "forceRemoteSettingsRefresh": true
}
```

If Anthropic's API replies that the organization has no server-managed settings, that counts as a successful fetch. The key affects only sessions that fetch those settings. Leave it out on runners serving Claude Tag channel sessions, which fail to start with it set. Self-hosted environments, which run cloud sessions on your infrastructure, are in public beta on Team and Enterprise plans.